**Q: In the PR Review Toolkit, code-simplifier is the agent that checks my code against CLAUDE.md and hunts for bugs, isn't it?**

That job belongs to code-reviewer, which checks CLAUDE.md compliance, detects bugs and issues, and reviews general code quality. The code-simplifier agent has a different purpose: it simplifies complex code, improves clarity and readability, and applies project standards, all while preserving functionality. A third agent, type-design-analyzer, handles types. It analyzes type encapsulation, reviews how invariants are expressed and rates the quality of the type design.